**The two Google permissions Claude for Google Workspace needs**

Claude for Google Workspace (beta) needs two Google permissions. "Display and run third-party web content in prompts and sidebars inside Google applications" shows the sidebar in Docs, Sheets, and Slides. "View and manage documents, spreadsheets, or presentations that this application has been installed in" lets Claude read and edit the one file you opened it in. Google enforces that limit unless you or your admin grants the Sheets permission for native Google charts. Claude does not request Gmail, Calendar, contacts, other kinds of Drive files, or network requests from your file.